**How Cloud Run resolves image tags for the Claude Gateway module**

Cloud Run resolves an image tag to a digest only when a revision is created, according to the README of the Claude Gateway Terraform module. Terraform creates no new revision while the `image` attribute is unchanged. Taken together, these two behaviors mean that re-applying the module under an unchanged tag does not deploy a new gateway version. A new tag, set through `image_tag`, is what changes the attribute.